**Which Agent Proxy version gets downloaded**

The version of the self-hosted Agent Proxy (public beta) that lands on your Linux VM is determined by Claude Code. The installation you use pins a proxy version, and that pinned version is the one fetched. Before the fetch begins, the terminal shows the license and beta notices. Both come from running `claude self-hosted-agent-proxy download` as the proxy's account, with the full path of its `claude` and with `--key-file` pointing at the Agent Proxy key file.